**`read`, `glob`, `grep`, `web_fetch`, `web_search`: the read-only research set**

These five tools of `agent_toolset_20260401` make up a read-only researcher in Claude Managed Agents (beta). With these five enabled in `configs` and every other tool disabled through `default_config`, the worker can search, read and report, citing a source URL or a file path. The Python SDK configuration below pairs the set with Claude Haiku 5.5, a smaller model suited to bulk reading.

```python
worker = client.beta.agents.create(
    name="Web researcher",
    model="claude-haiku-5-5",
    tools=[{
        "type": "agent_toolset_20260401",
        "default_config": {"enabled": False, "permission_policy": {"type": "auto"}},
        "configs": [{"name": n, "enabled": True} for n in ("read", "glob", "grep", "web_fetch", "web_search")],
    }],
)
```